A schema of `z.object({ url: z.string() })` describes the input as a string, so a tool in the Anthropic TypeScript SDK may add its own URL check at the top of `run`. When the check (here the application's `isValidUrl`) fails, the tool tells the model by throwing an error that carries a string or text blocks, the only content allowed:

```typescript
if (!isValidUrl(input.url)) {
  throw new ToolError(`Invalid URL: ${input.url}`);
}
```

The class isn't imported from `@anthropic-ai/sdk/helpers/beta/zod`, the module of the beta helper `betaZodTool`. Its import is:

```typescript
import { ToolError } from "@anthropic-ai/sdk/resources/beta/messages";
```